# Troubleshooting: Claude Code cannot reach Microsoft Foundry

This entry covers the Claude Code CLI when Microsoft Foundry is the model provider. Two failures concern the connection to Azure: one involves the credentials and the other involves the address.

## Symptom: the token request fails

```text
Failed to get token from azureADTokenProvider: ChainedTokenCredential authentication failed
```

With Microsoft Entra ID authentication, Claude Code obtains tokens through the Azure SDK default credential chain, for example from an `az login` session. When this message appears, there are two remedies, and you need one of them:

* Configure Entra ID on the environment where Claude Code runs.
* Copy an API key from the **Endpoints and keys** section of your resource in the Microsoft Foundry portal and set it as `ANTHROPIC_FOUNDRY_API_KEY`.

```bash
export ANTHROPIC_FOUNDRY_API_KEY=your-azure-api-key
```

Replace `your-azure-api-key` with the key you copied.

## Symptom: repeated connection errors on the first prompt

Claude Code connects to your Azure resource when you send the first prompt, so a wrong address shows up at that moment. Look at `ANTHROPIC_FOUNDRY_RESOURCE` and confirm that it holds the real name of your resource and not a placeholder. Claude Code constructs the endpoint URL from that value, which means a wrong name sends requests toward a host that does not exist.

## Checking the configuration

Run `/status` inside Claude Code. The API provider line shows `Microsoft Foundry` together with the resource name or base URL you configured, which you can compare with the name you noted when you created the resource.